# How the Claude API remembers which model took over

After server-side fallback hands a refused request to another model, the Claude API can send the conversation's next requests to that model directly. This is sticky routing, part of the `server-side-fallback-2026-07-01` beta, which also runs on Claude Models on Google Cloud (Anthropic managed). It rests on a small record, and the record explains much of the behavior.

Two things are stored: a hash of the start of the conversation and the ID of the model. The messages themselves aren't stored. Where no record is written, there is nothing to route by. That's the case under zero data retention (ZDR) and with customer-managed encryption keys, so such requests get no sticky routing. Message threads stand outside it as well, because a request continuing a thread never starts the routing or follows it.

The routing has boundaries in place and in time. It applies inside one workspace only. It lasts about 1 hour, measured from the latest request that it served, so each served request resets the starting point.

When the routing does apply, it acts before any streaming begins. Suppose a client names `claude-fable-5` and the conversation was earlier answered by `claude-opus-4-8`. The very first event, `message_start`, reports `claude-opus-4-8`. The settings in force are those written in that model's entry in `fallbacks`.

Even within the hour and the workspace, the routing is best effort. `claude-fable-5` can run again on any request, and client code must accept an answer from either model on every turn.